A rejected test request is not always evidence of a rewritten conversation. When the Claude Messages API returns a 400 finishing with `block_binding: Extra inputs are not permitted`, nothing can be concluded about preserved thinking, the check of replayed `thinking` blocks against the history they came from. Today that response is what the API gives when the beta header was left off. The remedy is to add the header that `thinking.block_binding` requires:

```http
anthropic-beta: thinking-binding-controls-2026-08-01
```